While asking Claude Code about a set of circuit-board photos, Yusuf notices a line he hasn't seen before and wonders whether a picture got lost on his side:

```text
API Error: an image in the conversation could not be processed and was removed.
```

The line means the API refused an image in the conversation, such as one over the size or dimension limits. If Yusuf still needs Claude to see that photo, he should resize it or crop it to the part that matters and attach it again. The API accepts up to 8000 pixels on the longest edge for a single image, or 3000 pixels with more than 20 images in context. Should the line show up turn after turn, updating Claude Code is the next step.